**Q: We have a wiki, a CRM, a project tracker, email, chat and shared files. If I'm setting up Anthropic's Enterprise Search plugin, which should I hook up first?**

The README for Enterprise Search, a plugin in Anthropic's knowledge-work-plugins repository, recommends starting with three: chat, email and cloud storage. It writes these as the placeholders `~~chat`, `~~email` and `~~cloud storage`. After those, add your wiki, project management tool and CRM as needed.

Each of these tools is connected via MCP, and you add them in your MCP settings. According to the README, search results become more complete as you connect more sources, so each later addition widens what Claude can search.